Lena, a researcher on macOS, points a filesystem Model Context Protocol (MCP) server at `./data`. From her terminal it finds the files. Launched by Claude Desktop, it does not.

The cause is the working directory. When a server is tested directly from the command line, the working directory is wherever the command is run. When an MCP client launches a stdio server from its config, the working directory may be undefined, such as `/` on macOS, because the client could be started from anywhere. Configuration and `.env` files should therefore always use absolute paths. In `claude_desktop_config.json`:

```json
{
  "mcpServers": {
    "filesystem": {
      "command": "npx",
      "args": [
        "-y",
        "@modelcontextprotocol/server-filesystem@2.4.1",
        "/Users/username/data"
      ]
    }
  }
}
```

The same principle applies to any stdio-based MCP client.